Telling what kind of evidence stands behind a trade-study score is handled with a label on each cell and a count of those labels in the memo header. A person's rating is marked `judgment`. A value computed from model values through a stated formula, with its inputs, is marked `estimate`. A result from a simulation, a test or the `analysis_results` in the variant manifest is marked `analysis`. Each score carries exactly one of these three labels, which the trade-study-report skill in Anthropic's Claude for Manufacturing plugin calls its basis.